Marcus lets Claude Code write his changes but types the commit himself, sometimes in a second terminal and sometimes with the `!` shell escape inside the session. He installed the security-guidance plugin for its deeper check at commit time and wonders whether his commits get it.

They do not. The plugin's commit and push review, a deeper agentic review that runs in the background, fires only when Claude runs `git commit` or `git push` through its Bash tool. Commits from Marcus's own shell, including the `!` escape, are not reviewed. To get the review, he asks Claude to commit or push the work.

Commit and push reviews are capped at 20 per rolling hour. The agentic form needs Python 3.10 or later. With an older Python it falls back to a single-shot review on first-party authentication and skips on third-party providers such as Amazon Bedrock.